Sofia's app checks for pending questions only when the whole session goes quiet. In a multi-thread job, one thread sat waiting for a user's consent while the others kept working, and the user saw nothing.

Claude Managed Agents (beta) on Amazon Bedrock sends `agent.mcp_elicitation` when an MCP server needs the person who created the session to act before a tool call can finish. A client should respond to that event the moment it arrives. Waiting for `session.status_idle` causes Sofia's delay, because that event comes only when every thread is idle.

The blocked thread also reports its own state. Its `session.thread_status_idle` event has `stop_reason.type` set to `requires_action`, and `stop_reason.event_ids` contains the id of the elicitation event. Sofia can show the request on arrival and use that id to mark which thread is waiting.